**Five misconceptions about thinking budgets on Claude Platform**

Extended thinking is the deprecated mode in which a request sends `thinking` with type `"enabled"` and a `budget_tokens` value. It is accepted by Claude Mythos Preview, Claude Opus 4.5, Claude Haiku 4.5, Claude Opus 4.6 and Claude Sonnet 4.6. These beliefs about it are wrong.

*"Easy questions skip the thinking."* With extended thinking on, a model such as Claude Haiku 4.5 thinks at the opening of each assistant turn, however simple the request is.

*"The budget is the ceiling."* `budget_tokens` is a target. Claude Haiku 4.5 may finish thinking far below it, and the one hard limit on the request is `max_tokens`.

*"Budgeted thinking has its own billing and block rules."* It has none. Billing, signatures, summaries and thinking blocks behave as they do for all thinking.

*"A budget is the way to control cost, even where adaptive thinking works."* If a model accepts both modes, adaptive thinking is the one to pick, and the effort setting is what adjusts reasoning depth and cost.

*"The budget can change freely from turn to turn."* A different `budget_tokens` on the next request causes cached messages to miss, so a conversation should hold a single value. A related trap is cache pre-warming: it relies on `max_tokens` set to 0, such a request can't carry a budget, and so pre-warming doesn't work with extended thinking.

One boundary applies to all five points. A developer can set a budget only through the Messages API. Managed Agents offers no such setting, and effort on the agent's model is the control to use there.